**Q: Say I've found one J.Crew piece I love, or I just know I've got a holiday party coming up. Style Advisor can start from either of those, right?**

Yes, both starting points work in Style Advisor, the AI stylist built on Claude that J.Crew launched on JCrew.com on November 12, 2026. A customer can begin with a single item and get suggestions for the pieces that complete the look. A customer can also say where they're going, whether that's a vacation, a holiday party or a wedding, and get recommendations for that occasion. In either case the recommendation starts from looks J.Crew stylists created for catalog shoots and is shown in photos.